**`deploymentLogo` in an MDM profile**

`deploymentLogo`, the Claude Desktop on 3P key for an organization's logo, leaves settings from other sources in force when it sits alone in an MDM profile or alongside app-behavior keys only. That kind of profile has the same costs as one carrying `organizationAnnouncement`. Update all devices first. A first profile blocks WSL (see `disableWslSessions`). Applied over a Setup configuration, it also takes Code's shell offline on macOS and Linux until Setup sets `allowedEgressHosts`.